The `low` level of effort, the Claude API's token-spending setting, gives the lowest cost and the quickest responses on Claude Haiku 5.5. It fits chat, short tool tasks and simple requests sent in high volume. Long agent prompts are its weak spot, because Claude Haiku 5.5 at `low` is more likely to skip a search, stop early or skip a check.

```json
{"output_config": {"effort": "low"}}
```